The download link for a Claude data export arrives by email once the export has been processed. Generating the export can involve a small delay. The message goes to the email address associated with the Claude account, and the link alone is not enough to get the file: the user must be signed in to that account to download the data.